# Recipe: resuming an interrupted Claude Haiku 5.5 response

**Problem.** A Messages API reply from Claude Haiku 5.5 stops with `stop_reason: "max_tokens"`. The code inherited from Claude Haiku 4.5 recovers by resending the partial reply as the last assistant turn for the model to continue. That pattern is an assistant prefill. Claude Haiku 4.5 allows it with thinking off, but Claude Haiku 5.5 refuses it with a 400 error in every thinking configuration.

**Solution.** Put the continuation in a user message, substituting the interrupted text for the placeholder:

```json
{
  "model": "claude-haiku-5-5",
  "max_tokens": 16000,
  "messages": [
    {
      "role": "user",
      "content": "Write the product overview: ...\n\nYour previous response was interrupted and ended with [previous_response]. Continue from where you left off."
    }
  ]
}
```

**Reduce the interruptions.** Two properties of Claude Haiku 5.5 put pressure on an old limit. Its tokenizer, shared with Claude 4.7 and later models, generates approximately 30 percent more tokens than Claude Haiku 4.5 for identical input text, and a limit tuned for the older model might cut off equivalent output. Thinking also spends from `max_tokens`, and a small limit can be exhausted before any text appears, which leaves nothing to resume. Raise the limit to make room for thinking, or select a lower level in `output_config.effort`.

**Other prefills in the same codebase.** Each purpose has its own substitute on Claude Haiku 5.5. Context reminders belong in the user turn. A prefill that suppressed an introduction becomes a system prompt instruction to answer directly. One that shaped the output format gives way to structured outputs, and classification can rely on tools with enum fields.